**Limiting a hook to certain tools**

A Claude Code hook can target one tool, several, or all of them. For a single tool the author writes its exact name, such as `"Write"`. Several names are joined with pipes, as in `"Read|Write|Edit"`, and `"*"` covers every tool. A regular expression handles families of tools: `"mcp__.*__delete.*"` catches all MCP (Model Context Protocol) delete tools. Letter case must be right, because the comparison is case-sensitive. Anthropic's hook-development skill places this string in the entry's `matcher` field.